**I'm new here. Claude decides for itself how much to think, so do I get any say?**

You have two ways to influence it. The main one is effort, a setting that changes how readily Claude starts thinking and how deeply it goes. Turn effort up when hard questions are coming back with shallow answers. Turn it down when routine requests cost more than they should or take too long.

The second way is the prompt. When a single turn is unusually hard, or unusually routine, you can steer thinking from the prompt for just that turn. Say a planning assistant mostly handles simple scheduling, and one message asks it to untangle a conflict across several calendars: prompt steering fits that one message, while effort fits the workload overall.